**`--publish-report` for `claude plugin eval`**

`--publish-report` publishes the HTML report of a plugin eval in a case where it would otherwise stay local. One such case is a run that a Claude Code session started, for example when you ask Claude to run the suite for you. By default that run keeps its report local, and its `Report:` line says `kept local`. Adding the flag to the command publishes the report:

```bash
claude plugin eval . --publish-report
```